The Model Context Protocol (MCP) Transports Working Group leaves application-layer behavior out of its scope. That exclusion applies to MCP primitives such as tools, resources, prompts, tasks, agents and events. It includes application state, application-session meaning, task lifecycle, and event or subscription semantics. The group still coordinates with others in cases where one of those features depends on binding or message-flow behavior.